An order-lookup agent on self-hosted Claude Managed Agents (beta) might need a shell and one in-house function. In Python, write the async function `get_order_status`, decorate it with `@beta_async_tool`, and import `beta_bash_tool` from `anthropic.lib.tools.agent_toolset`. Then hand `EnvironmentWorker` a factory that takes `env`, the session's `AgentToolContext`. Your list takes the place of the default standard agent toolset, and any tool missing from it gets no answer from the worker. The option is `tools` (Go: `ToolsFunc`).

```python
@beta_async_tool
async def get_order_status(order_id: str) -> str:
    """Look up an order in the internal fulfillment system by order ID."""
    return f"Order {order_id}: shipped"

worker = EnvironmentWorker(client, environment_id=environment_id,
                           environment_key=environment_key,
                           tools=lambda env: [beta_bash_tool(env), get_order_status])
```